`/design-sync` is the Claude Code command involved in publishing a user's design system to Claude. Version 2.1.334 changed it in two ways. When a session can't publish the design system, the command now says why. It also publishes when telemetry is off. Both changes appear in a single entry of the Claude Code changelog for that release.